**If I quit Claude Desktop, does my Cowork reminder still go off on time?**

No. Where an organization deploys Claude Desktop with its own model provider, you can ask Claude in a Cowork task to remind you of something later, but a reminder in a task on your computer comes only while Claude Desktop is open. Closing the app doesn't lose the reminder. If it falls due while the app is closed, it comes after you open the app again. Say you asked Claude to remind you at 3 PM to call Dana, quit the app at 2, and reopened it at 5: the reminder reaches you after that 5 PM launch. For anything that depends on the exact time, leave Claude Desktop running.